**Adding a WebSocket handshake check to my Claude browser driver. Can I feed the socket URL straight into the example `is_allowed()`?**

Not unchanged. The example URL policy for the SDK browser toolset (Python and TypeScript, beta) accepts only `http` and `https` URLs on its listed hosts, plus `about:blank`. Its final check in Python is:

```python
return parts.scheme in ("http", "https") and listed
```

A `ws://` or `wss://` URL fails that test even when the host is listed. Rewrite the scheme first, turning `ws://` into `http://` and `wss://` into `https://`:

```python
def websocket_allowed(url: str) -> bool:
    if url.startswith("wss://"):
        url = "https://" + url[len("wss://"):]
    elif url.startswith("ws://"):
        url = "http://" + url[len("ws://"):]
    return is_allowed(url)
```

Apply the same rewrite before `isAllowed()` in TypeScript. The example policy isn't production grade.